An AWS credential export that never finished could once leave Claude Code waiting forever. The release of November 25, 2026, numbered 2.1.332, ended that open-ended wait by adding a timeout, so the wait stops once 10 minutes have passed. The name under which Claude Code applies this 10-minute timeout is `awsCredentialExport`.